An earnings preview report on one company needs a fixed HTML foundation into which research can be placed. In Anthropic's GitHub repository anthropics/financial-services, that foundation comes from the partner-built S&P Global plugin. One of the plugin's skills gathers research across Phases 1-5, and that research supplies the data, charts and narrative used to customize the report. The skill is named earnings-preview-beta, and the file that carries its HTML template is `report-template.md`.